**Worked example: operating a self-hosted environment in Claude Managed Agents**

An operator runs a Claude Managed Agents (beta) environment with `type: "self_hosted"`. Such an environment has a work queue whose items are claimed by workers, and two endpoints exist specifically for it. Both use `x-api-key` authentication.

The operator begins by checking the queue with WorkQueueStats, which reports depth, pending items and workers:

```bash
curl "$API_BASE/v1/environments/$ENV_ID/work/stats" \
  -H "x-api-key: $API_KEY" \
  -H "anthropic-version: 2026-10-21" \
  -H "anthropic-beta: managed-agents-2026-04-01"
```

One claimed item is no longer wanted, so the operator ends it with StopWork, passing the work ID in the path:

```bash
curl -X POST "$API_BASE/v1/environments/$ENV_ID/work/$WORK_ID/stop" \
  -H "x-api-key: $API_KEY" \
  -H "anthropic-version: 2026-10-21" \
  -H "anthropic-beta: managed-agents-2026-04-01"
```

The shell variables hold the API base URL, the API key and the two IDs. In Python and TypeScript, the equivalents are `client.beta.environments.work.stats` and `client.beta.environments.work.stop`.

Next, a colleague asks to attach a GitHub repository to a session in this environment. The request would be rejected: self-hosted environments refuse `github_repository` and `file` resources alike, and accept `memory_store` alone. A memory store must also be supplied when the session is created, since `POST /v1/sessions/{session_id}/resources` cannot add one afterward.

The session is a multiagent one, so the operator finally watches a single subagent's thread, its own event stream, over server-sent events. The path is `GET /v1/sessions/{session_id}/threads/{thread_id}/stream`, without the `events` segment found in the session-level `/events/stream`. The SDK method is still called `client.beta.sessions.threads.events.stream`.